**Q: For wildfire scoring from satellite photos, can't I just attach the image and tell Claude "provide a fire risk score"?**

A structured prompt is the better choice. The fire risk example in the Claude Academy course on Claude with Google Cloud's Vertex AI walks Claude through five steps:

1. Residence identification
2. Tree overhang analysis
3. Fire risk assessment
4. Defensible space identification
5. Fire risk rating from 1 to 4

Each rating level has defined criteria. Rating 1 (Low Risk) means no branches overhanging the roof and good defensible space, while Rating 4 (Severe Risk) means overhang above 50% of the roof and dense vegetation against the structure. The prompt asks for one summary sentence per step, with the numerical rating as the final response. On a heavily tree-covered property, Claude correctly returned "3 (High Risk)".